A parent organization's key won't work for breaking down spend by the tags on claude.ai projects. A developer who needs that breakdown should go to the Claude Enterprise organization's primary owner, the person who turns on the Analytics API and creates the credential. What the owner creates is an Analytics API key with the `read:analytics` scope, which the Usage and Cost Analytics API requires for its beta reports by project tag.